A developer at a meal-kit company installed purchase tracking for X ads, and the marketing team now doubts that it fires correctly. He needs a structured check. The `x-ads-conversion-qa` skill in the X Ads - Automations.app plugin, a read-only Claude marketplace listing, gives Claude the steps. Working from sanitized summaries, Claude confirms four things: the event name, the account, the intended trigger, and the first and last observed occurrence of the event. It then compares confirmed business events, such as the orders the company knows took place, with the events the platform recorded. That comparison runs over matched dates, so both counts describe the same period.